**Live**, in the Claude Console's **Sign-up with Claude** column, means that a connector's **Continue with Claude** dialog box (Signing in with Claude beta) reaches your users within about 2 hours. As soon as the dialog box appears, test it from your listing. Reversing the change has a similar delay: you contact Anthropic support to turn the dialog box off, and that also takes about 2 hours.